"I can't comment on my figures, and there's no editor for my LaTeX file." An IT administrator at a biotech company on Claude's Enterprise plan gets this ticket from a researcher who uses Claude Science in Claude, and a second researcher adds that results have no interactive view.

All three symptoms point to one setting. On Team and Enterprise plans, the interactive viewers, the comments and the LaTeX editor in Claude Science need **Artifacts** turned on. When people don't see these features, an Owner should check **Organization settings > Artifacts**, at claude.ai/admin-settings/artifacts. If the administrator is an Owner, she can check that page herself. Otherwise she asks an Owner to look at it.